Work you created in Claude Desktop reaches a new computer through a zip file exported from the old one, provided your organization allows the move. That file can hold web app content too: chats and projects from Claude for Government Web are included if you imported them on the old computer earlier. The reverse isn't true. Your Claude Desktop work isn't covered by the other route, the import from Claude for Government Web, which is limited to what the web app held.